Tomás, a junior developer at a logistics firm, is writing a helper function that retires an agent's old collection of notes. He knows the collection by its friendly name and wonders whether that name goes into the URL.

He needs the ID. The collection is a memory store, which is a named container for agent memories in the Claude API (beta). The Archive a Memory Store endpoint has a single path parameter, `memory_store_id`. It is a string holding the ID of the store to archive, and such IDs look like `memstore_...`.

```
POST /v1/memory_stores/{memory_store_id}/archive
```

His function should accept that ID and substitute it for `{memory_store_id}`. Because an archive is permanent, Tomás also has the function print the ID and ask for confirmation before it makes the call.